**Using the Slack connector in a conversation**

The Slack connector is turned on inside a claude.ai conversation by selecting **+** at the lower left of the message box, selecting **Connectors**, and switching on **Slack**. Claude then searches the workspace's channels, direct messages, and files and answers from what it finds. A sample question is "What did the team decide about the launch date in #product-planning last week?" The connector is offered on Team and Enterprise plans, and the member connects their account beforehand.